Moving a request for Claude in Amazon Bedrock (`bedrock-mantle`) from one language to another changes the syntax around the model name, while the name itself is fixed. One ID, such as `anthropic.claude-opus-5-5`, serves cURL and the Python, TypeScript, C# and Go SDK clients:

| Caller | How the model is set |
| --- | --- |
| cURL | `"model": "anthropic.claude-opus-5-5"` |
| Python | `model="anthropic.claude-opus-5-5"` |
| TypeScript | `model: "anthropic.claude-opus-5-5"` |
| C# | `Model = "anthropic.claude-opus-5-5"` |
| Go | `Model: "anthropic.claude-opus-5-5"` |